The Microsoft Dataverse plugin, which connects AI coding agents to Microsoft Dataverse, rests on four tools. They are the official Dataverse MCP (Model Context Protocol) server, the Dataverse CLI, the Python SDK, and the PAC CLI. Two of the four are command-line tools, one is a software development kit for Python, and one is an MCP server.